**Q: How do I decide whether our Cowork monitoring events include the actual prompts and replies, or just the metadata?**

Cowork's OpenTelemetry events (Team and Enterprise plans) can carry content such as user prompt text, model response text, and tool inputs on top of metadata. Two settings determine what reaches your collector:

- **Content capture**: checkboxes in **Organization settings > Data and privacy**, set once for the whole organization. Not every organization has these checkboxes yet.
- **`otlpContentCapture`**: a managed configuration key, also known as a device policy, that you deploy to each user's device.

If you use neither, current versions of Claude Desktop, the web, and the mobile app send only metadata, though some older Claude Desktop versions send content.